Two connections and one real run come before any interview questions in the standard first session of Anthropic's Small Business plugin. The bookkeeping ledger is connected first, and a look at cash flow follows right away through the `cash-flow-snapshot` skill. Mail is the second connection, with the owner picking the provider. The questions about the business wait until both tools are in place. That ordering makes up part of the happy-path sequence for the smb-onboard skill.